**Q: I found Claude Console instructions for using Covered Models with 30-day retention. Do I follow those for my Microsoft Foundry deployment too?**

No, those steps aren't the ones for Foundry. Covered Models require 30-day data retention unless you qualify to use them with zero data retention. To use them on Microsoft Foundry with 30-day retention, follow the support article titled "Data retention practices for Covered Models":

https://support.claude.com/en/articles/15425996-data-retention-practices-for-covered-models

The retention settings of a Claude Console organization don't apply to calls made through Foundry, where Anthropic configures retention for each Azure subscription. If you want to know whether you qualify for zero data retention with these models, ask your Anthropic account team.